**Precision and recall tracking for Claude moderation systems**

Precision and recall tracking is the kind of measurement that Anthropic recommends for a content moderation system built on Claude once it is in production. Performance should be assessed regularly with metrics such as these two, not checked a single time before launch. The resulting data feeds an iterative cycle of refinement that covers three things: the moderation prompts, the keywords, and the assessment criteria. Content moderation is a classification problem, so classification evaluation techniques also apply when determining its accuracy.